**Unsolicited tasks in SEP-2663**

Unsolicited tasks are allowed, in addition to immediate results, by SEP-2663, the MCP Tasks Extension proposal created 2026-04-27. The client signals support in its per-request capabilities, and the server decides per request whether to return a task, an asynchronous handle the client polls. This promotes tasks to a first-class concept meant for all persistent operations, not a parallel and somewhat specialized one. The SEP cited MCP's move away from stateful protocol interactions, the experimental state of tasks, and a reduction in the specification's overall complexity. It is a Final, historical record; the current specification is authoritative.